AirOps, Runway, and Webflow were listed as new marketing and creative partners in Claude Marketplace, as Anthropic reported in the Claude changelog on November 4, 2026. Claude Marketplace is where teams find partner tools and services to get more from Claude. The three arrived in the same update that added security, development infrastructure, and productivity listings.